The `Branch <name> is not on GitHub` line from Claude Code's `claude --cloud` shows up when, for example, you never pushed the branch, or GitHub deleted it after its pull request merged. The line names the point the cloud session started from in place of your branch. If that point has what your task needs, keep using the session as it is. If it doesn't, push the branch and start a new session, which then clones your branch.